**`starting_at`: accepted values**

`starting_at` opens the reporting period in Claude Platform's Usage and Cost Analytics API, which is in beta. Its value is an RFC 3339 timestamp carrying a UTC offset, such as `2026-09-01T00:00:00Z`, and the bound is inclusive. Two conditions restrict how old it may be, and both must hold: the timestamp falls on or after January 1, 2026, and it lies within the last 456 days.